**Can we collect conversation transcripts for our Claude tutoring app's eval now and work out the scoring target later?**

Settle the target at the start, while you are defining what an eval input is. When an input is a multi-turn conversation, there are three candidates for what gets graded:

- the final response only
- each assistant turn, independently
- the trajectory as a whole

These can disagree about the same transcript. A turn that reads fine alone may follow from an earlier wrong turn, so independent per-turn scores can look good for a conversation that failed. Unless someone explicitly wants per-turn grades, choose the conversation outcome as the default.